**We resell Claude through our own product. Can we just tell all our customers they get zero data retention?**

Not all of them automatically. Before a platform built on Claude Platform offers zero data retention (ZDR) to its own customers, which Anthropic calls "end customers," it has to check which ones are eligible. Eligibility has two parts, and both must hold: the end customer has a direct agreement with you, and the end customer meets Anthropic's eligibility criteria. A company that meets the criteria but has no direct agreement with you doesn't qualify, and a signed agreement alone isn't enough either. The check applies to certain models only.